Sometimes a chat has not been deleted, yet Anthropic's Compliance API answers 404 for a tool-generated file or artifact that came from it. The ID then needs confirming against what the chat's messages currently list, and a file that is no longer listed might have been deleted separately from the chat. Calling Get chat messages returns those messages, and the lists to inspect are the `artifacts` and `generated_files` arrays.